A Console Admin API key gains an extra ability depending on when it is made. If the Safety Cases API is available to the Claude Console organization at creation time, the key can read that organization's Safety Cases and respond to them. There is no option to exclude this access from the key. For that reason, the number of people who can create such a key, and who can hold it, should be kept limited.